`POST /v1/vaults/{vault_id}/credentials/{credential_id}/archive` is the Archive a Credential endpoint of the Claude API, and it is in beta. It archives one credential that is stored in a vault. The caller replaces `{vault_id}` with the identifier of the vault that holds the credential and `{credential_id}` with the identifier of the credential. The HTTP method is `POST`, and the path ends in `/archive`.

```
POST /v1/vaults/{vault_id}/credentials/{credential_id}/archive
```